**Connectors are read-only, right?**

*My understanding is that hooking a tool up to Claude only lets it pull information out. So if I want something actually done in that tool, I still have to go do it myself?*

Not in every case. Claude has Interactive Connectors, which let Claude take actions in external tools and not just read data from them. A connector is an integration between Claude and an outside tool or data source, and the interactive kind goes beyond retrieval. If your goal is for Claude to do something in the other tool, Interactive Connectors is the name to look for. It's also worth knowing as an administrator: you shouldn't treat every Claude connector as read-only when deciding what to roll out.